An oversized `max_tokens` does not cause the Claude API to turn a request away. When the input tokens and `max_tokens` add up to more than the context window, the request is accepted. Token counting can reveal the conversation's size beforehand. If the output does grow all the way to the limit, generation ends, and the response reports `model_context_window_exceeded` as its `stop_reason`.